**`USER_QUESTION` and its direct search results**

`USER_QUESTION` holds the sample question in the Claude Cookbook's Pinecone retrieval-augmented generation recipe (Python, February 18, 2024). Embedded directly with Voyage AI's voyage-2 model and run against the Pinecone index of Amazon product descriptions, it returned five matches listed from highest score to lowest. The scores ran from about 0.773 down to about 0.765. Most of the products were science kits, including the Scientific Explorer My First Science kit and a magnet kit.

```python
USER_QUESTION = (
    "I want to get my daughter more interested in science. What kind of gifts should I get her?"
)
```